A dental-office scheduling tool is written in C#. Its developer, who came from Go, wants to time just the appointment-summary call and assumes that an extra hook will be tacked on behind the logger already set on the client.

That assumption holds in every Anthropic SDK except C#. Middleware, which C# registers as handlers, is code that runs before a request is sent and after the response arrives. At client creation it is written `Handlers = [first, second]`. For a single request, the C# SDK has you set a whole new list of handlers, and they run in the order of that list.

The developer's list for the summary call should contain both handlers, arranged deliberately. With logging listed first and timing second, logging wraps timing: logging "before", timing "before", timing "after", logging "after". Listing timing first makes timing the outer layer.